**My plugin failed the Anthropic directory checks. How do I tell whether it was actually rejected?**

Open the plugin from **Submissions** in the developer portal at claude.ai/directory/manage and look for two signs. A rejected submission states that the version was not approved, and its **Review** tab carries a **Resubmit for review** control. No other kind of submission shows that control, so if it's missing, the submission hasn't been rejected.

Rejection has two causes: an Anthropic reviewer decides against the submission, or the security scan fails on a plugin that has never been published. Check this first, because a rejected submission is fixed by resubmitting, while one that wasn't rejected only needs a new commit on its tracked branch.